**Does an inclusion proof protect every field on the event, `workspace_uuid` included?**

No. Proofs from the Access Transparency transparency log (beta, Claude Compliance API) cover the fields that go into a leaf, the deterministic serialization of an event that is committed to the log. Leaves have versions, and a served field that appears in no leaf version falls outside the proof. `workspace_uuid` is one such field: you may see it on an event, but verification says nothing about it.

The same rule applies to new fields. When a field is added to Access Transparency events later on, it gains coverage only after a leaf version includes it.